# Code review: a manifest change for Claude for Excel behind an LLM gateway

The change under review adds `disabled_features=thumbs,file.upload` to the manifest of a Claude for Excel deployment that connects through a gateway. The manifest's `<Version>` still reads `1.0.0.1`, and its existing URL is this:

```text
https://pivot.claude.ai/?gateway_url=https://ai-gateway.example.com/v1&amp;gateway_token=sk-gw-xxxxx&amp;m=excel3p-1.0.0.1
```

**Comment 1, blocking: the token sits after `?`.** Everything in the query string goes to the server each time the add-in loads and ends up in request logs. A fragment does not leave the browser. The add-in logs a console warning about this placement and stops reading the key there from October 19, 2026. Please change the URL to:

```text
https://pivot.claude.ai/?gateway_url=https://ai-gateway.example.com/v1&amp;m=excel3p-1.0.0.1#gateway_token=sk-gw-xxxxx
```

The same rule covers `azure_api_key`, `google_client_secret`, `otlp_headers`, `inference_headers`, and `mcp_servers` if anyone adds them later.

**Comment 2, blocking: update both copies.** The fix has to land in `SourceLocation` and in the `Taskpane.Url` resource. Keep the `&amp;` escaping, since this is XML.

**Comment 3, blocking: the version is unchanged.** Move `<Version>` up, for example to `1.0.0.2`, before redeploying from the Microsoft 365 admin center. Every manifest change needs a higher version number under Microsoft's rules, and without it Office can keep the old manifest in use.

**Comment 4, approved: the feature list.** `disabled_features` switches off individual add-in features, each named by a slug. A comma-separated manifest parameter is the right form for one list that covers the whole organization. If teams later need different lists, return the key from a bootstrap endpoint as a JSON array, which can differ per user. The add-in ignores slugs it does not recognize, so a slug from a newer add-in version does no harm on an older deployment.